Blocking or accepting a contact, marking one as important or primary, setting a category and switching auto-summary on or off are contact management actions that Claude can take, provided the user has enabled write access. Reclassifying smart categories is another organizing job Claude can do. The Spark plugin in the Claude marketplace offers both as part of connecting Claude to an email inbox.